A shift-scheduling service for a factory runs on a network where outbound traffic only gets through by way of a proxy server. Its Java developer needs the Claude API calls to take that route and is deciding between a launch flag and application code.

Either works with the Anthropic Java SDK. By default the client uses the JVM's proxy settings, such as `-Dhttps.proxyHost`, so a JVM started with those settings needs no proxy code. To set the proxy in code, give the builder's `proxy()` method a `java.net.Proxy` object holding the proxy's hostname and port:

```java
import com.anthropic.client.AnthropicClient;
import com.anthropic.client.okhttp.AnthropicOkHttpClient;
import java.net.InetSocketAddress;
import java.net.Proxy;

AnthropicClient client = AnthropicOkHttpClient.builder()
    .fromEnv()
    .proxy(new Proxy(Proxy.Type.HTTP, new InetSocketAddress("proxy.example.com", 8080)))
    .build();
```

The developer replaces `proxy.example.com` and `8080` with the factory proxy's own hostname and port.